**Q: I maintain an open-source project in a public repo. I typed `/ship` in Claude Code expecting it to commit my edits, and it didn't. Bug?**

That is expected behavior. `/ship`, the Claude Code command that opens a pull request, reviews it, and works on feedback and failing checks, doesn't commit in a public repository.

In a public repository, the commit is a step you take yourself. Put your change on a branch other than the default branch and commit it there. For example, if you have been editing on your default branch, move the work to a separate branch for the fix and make the commit on that one. Then type `/ship`.